**Capping repetitions in a gym workout planner**

A fitness app asks Claude for workout plans and wants repetitions between 1 and 30 and exercise names that fit a watch screen. The developer writes:

```json
{
  "reps": {"type": "integer", "minimum": 1, "maximum": 30},
  "exercise": {"type": "string", "maxLength": 24}
}
```

Structured outputs in the Claude API hold responses to a JSON schema, but `minimum`, `maximum`, `multipleOf`, `minLength` and `maxLength` are unsupported. What happens next depends on how the schema is defined. Given a Pydantic model or a Zod schema, the Python and TypeScript SDKs remove such constraints from what they send and validate them client-side. A raw schema in `output_config` goes out unchanged, with no such handling.

The developer can move the plan into Pydantic or Zod and keep the limits there, or delete them from the raw schema and check the values in app code.